**The Match verdict in the daily Security posture check**

Match requires no action in the Compliance API's comparison of a control's newest stored attestation activity with its Security posture endpoint entry. A `null` `state` is read as `in_force`. Match applies for:

- `attested`, `changed`, or `renewed`: `created_at` equals `attested_at`, `state` is `in_force`, and `status` pairs with the activity's value.
- `cleared` or no activity: `attestation` is `null`, unless `status` is `failed` with a `null` `current_value`.
- `lapsed` with `accepted_risk`, `completed`, or `control_failed`: `attestation` is `null`.
- `lapsed` with `accepted_risk`: the attestation has the earlier activity's time and `state` `check_passing` or `setting_changed`.